**Q: Sometimes my agent reaches a hard decision in the middle of a task. Does Claude Managed Agents have a built-in way to get a second opinion without ending the turn?**

It does, and it is called an advisor. Since August 7, 2026, a Claude Managed Agents session can have an advisor model that the session's primary thread consults mid-turn for strategic guidance. You configure it in the agent's multiagent roster with an entry of this type, naming the `model` to consult:

```json
{"type": "advisor"}
```

One rule restricts your choice of model: the advisor must be at least as capable as the agent's own model. A less capable model doesn't qualify for the role.